**I expected the electric vehicle text in Anthropic's Claude support example to repeat the whole car coverage list. Does it?**

No. `STATIC_ELECTRIC_CAR_INSURANCE`, the Python constant that describes Acme's electric car product, refers to the standard coverages without listing them again and describes what comes on top. The central lines, inside its `<static_context>` tags, are:

```text
In addition to standard coverages, we offer:
- Safeguarding expensive battery systems
- Covering home charging equipment
- Adapting to the rapidly evolving world of electric vehicles
```

The block also names a few vehicles (Rivian, Nissan Leaf, Chevrolet Bolt) and extends to any other electric vehicle. Liability, collision, and the remaining standard coverages are listed in the separate `STATIC_CAR_INSURANCE` constant, and both constants are joined into the same task prompt.